**A beta header that InvokeModel never consults**

A developer calling Claude through Amazon Bedrock's InvokeModel API might set an `anthropic-beta` header out of habit from the Claude API. That API, however, takes the names of experimental features from the body of the request, so the header is the wrong place for them. The comma-separated header value `feature1,feature2,feature3` becomes three separate strings in a body array:

```json
"anthropic_beta": ["feature1", "feature2", "feature3"]
```

The field is spelled with an underscore: `anthropic_beta`.